**How held-out cases stay out of proposed edits**

A test score means little if test content shaped the edit being measured. Hill-climbing a Claude-powered app on an eval prevents this through structure. The analyzer subagent, which suggests changes, is limited to the train split, while the main session coordinating the loop works from numbers and opens no transcripts of its own. With no path from held-out cases to the proposal, leakage is ruled out. This separation is the data-isolation guarantee.